OpenAI SDK compatibility came to the Claude API on February 27, 2025, in the form of an OpenAI-compatible API endpoint. It let developers test Claude models in an existing OpenAI integration after changing only three values: the API key, the base URL and the model name. The compatibility layer's scope was core chat completions functionality.